A consultant has Ubuntu install notes for a Zoom meeting program, but her new client, a chain of fitness studios, runs CentOS. She needs that system's package names for the compiler, the XCB libraries and graphics.

The partner-built Zoom plugin in anthropics/knowledge-work-plugins gives a separate CentOS 8/9 list in its Linux reference for the Zoom Meeting SDK:

```bash
# Build essentials
sudo yum install cmake gcc gcc-c++

# XCB libraries
sudo yum install \
    libxcb-devel \
    xcb-util-devel \
    xcb-util-image \
    xcb-util-keysyms

# OpenGL/Mesa (for runtime)
sudo yum install \
    mesa-libGL \
    mesa-libGL-devel \
    mesa-dri-drivers
```

These names differ from the Ubuntu ones, so her apt-get notes do not carry over. The three Mesa packages are labelled as being for runtime. On CentOS 9, the reference also enables required repositories (`crb`, `epel-release`, `epel-next-release`) before the XCB step.